**Q: If a bug sends customer B's profile ID on customer A's request, the Claude API will reject it, won't it? And my Linked billing test org is a free sandbox?**

Both assumptions are wrong. In Linked billing (beta), a customer-billed request that names a different linked customer's user profile is charged to that other customer's organization, and you get no error. Your back end has to check the profile ID on each request, whether it sets the `anthropic-user-profile-id` header directly or passes `user_profile_id` in the Python SDK.

The test customer, a second Claude organization of your own used to try the flow, pays real money for requests billed to it, exactly like any other customer.